`z.nativeEnum(...)` is the Zod function that the mcp-builder skill's Node/TypeScript MCP server guide uses to validate an enum input. A TypeScript enum is defined first and passed to it. Chaining `.default(...)` supplies a fallback value, and `.describe(...)` documents the field. The guide, in Anthropic's anthropics/skills repository, covers v1 of `@modelcontextprotocol/sdk` and is for projects that already depend on v1.

```typescript
enum ResponseFormat {
  MARKDOWN = "markdown",
  JSON = "json"
}

const SearchSchema = z.object({
  response_format: z.nativeEnum(ResponseFormat)
    .default(ResponseFormat.MARKDOWN)
    .describe("Output format")
});
```